Someone holding a Claude Pro, Max, or Ultra plan, a Team or Enterprise plan, or a Claude Console account already has what is needed to start using Claude Code. The credentials must match the account type, so Claude plan holders sign in with their Claude credentials and Console users sign in with their Console credentials. The steps are to download Claude Code and then log in with whichever set applies.